Two agencies share one building and one gateway, and Fatima administers it. She has to permit both agencies' Claude for Government accounts while refusing all others. Her gateway also rewrites header names in lowercase, and she is unsure whether that, or a space after a comma, will break the rule.

Neither causes trouble for tenant restrictions, the Claude for Government feature that limits which tenants a network can reach. The header is named `Anthropic-Allowed-Tenant-Ids`, and header names are not case-sensitive, so the appliance may send any casing. The value is one or more tenant IDs separated by commas, and whitespace around each ID is ignored:

```text
Anthropic-Allowed-Tenant-Ids: umb_00000000-0000-4000-8000-000000000000, umb_11111111-1111-4111-8111-111111111111
```

The freedom on casing covers the name only. The UUID inside each tenant ID must be lowercase, and both IDs belong in a single header.